Listing a bot in the `steward:` block of `.claude/skills/steward/SKILL.md` isn't enough if the github.com repository is on **Manual**. Getting Claude Code's PR Steward onto that bot's pull request takes an Owner switching the repository to **On**, followed by a `@claude steward` comment from someone with write access. The switch reaches beyond bots, because eligible pull requests from people then get PR Steward too. The control the Owner changes is the repository's **Steward** setting.